**Porting checklist: moving a telemetry destination script between Claude platforms**

A destination is the OTLP endpoint, plus authentication, to which the Claude API sends OpenTelemetry spans. This Python SDK call adds one through the Admin API and needs admin credentials:

```python
import anthropic

client = anthropic.Anthropic()

destination = client.organization.telemetry_destinations.create(
    endpoint_url="https://gateway.example.com/otlp",
    headers={"authorization": "Bearer YOUR_OBSERVABILITY_API_KEY"},
    traces={"content_mode": "metadata_only"},
    workspaces={"type": "all"},
)

print(destination.id)
```

**For Claude Platform on AWS**

- Sign requests with AWS credentials and send them to `https://aws-external-anthropic.{region}.api.aws`.
- Check the IAM policy. It determines who manages destinations, and also who adds or removes a workspace, as the Console on this platform has no Workspace Admin role.
- Limit each request to your AWS account's workspaces in the Region that receives the request.

**For Claude Models on Google Cloud (Anthropic managed)**

- Authenticate with Google Cloud credentials, whether you use the SDK, the `ant` CLI or HTTP.
- In CLI steps, remove any `ant auth login`, and clear other CLI credentials such as `--profile` and `ANTHROPIC_API_KEY`.
- Point cURL and other HTTP requests at the base URL for organization-level routes, the one ending in `/claudeOrganization/invoke`.

**For a change of language**

- The content size setting is `traces.max_content_bytes`. C# and Go write it `Traces.MaxContentBytes`, while Java and PHP write it `traces.maxContentBytes`.
- Its unit is bytes. Choose a size that the receiving observability platform accepts.

**On every platform**

- Replace the example URL and header with your observability platform's values.
- Remember where the data ends up. Once delivered, traces are held by the service you chose, outside Anthropic, and that service's retention and access controls apply.